WebMCP Evaluator, according to its Claude marketplace listing, "gives you the build list beyond a free scan score." The plugin reviews one public HTTPS page and produces a build plan for making it ready for AI agents. The listing suggests two follow-up requests once the plan exists. A user can ask Claude to summarize the plan for the site owner, or can ask Claude to turn the plan's recommended tools, the tools to add, into WebMCP registration code.